A failing patch to the Zoom Phone call handling API calls for a review of four details. A developer verifies that enum and action values are valid in the current API version, that numbers use E.164 format wherever the API requires it, that the payload subsetting fits the endpoint context, and that `extensionId` has the correct target type. This review is the "Call handling API patch fails" entry in the Phone troubleshooting guide of the Zoom Plugin, a partner-built plugin for Claude.